**Built-in tools in a session, plus your own**

A session in which Claude draws on a provided set of tools autonomously is available on Claude Platform, and a developer can extend it with custom tools. Those custom tools are added in a way particular to the product, so a developer should follow its own method for them. The product offering this built-in toolset is Claude Managed Agents.